Every weekday, whoever arrives first at a video streaming company's infrastructure team looks over the service dashboards and types a status into Slack. When that person is late or on leave, nobody posts anything.

Claude Tag can take over with a recurring dashboard check. A single Slack message, pasted in the channel that receives the alerts, sets up a standing check that posts every morning:

```text
@Claude every morning at 7, check the service dashboards and post one line per service: green, or what's off and since when.
```

The message carries the schedule, the thing to check and the output format. Each service gets one line, either green or a note of what is off and since when. For Claude to read the dashboards, the channel needs a Monitoring connection such as Datadog, Sentry or PagerDuty.